Most often, a Google Workspace email mismatch with Claude arises because one side sends an alias and the other sends the primary address: SCIM provisions the alias while SAML logs in with the primary email, or vice versa. The two strings differ, so Claude cannot match them. Admins of Claude Enterprise plans and Console organizations with SCIM provisioning should avoid aliases, organization-unit-derived addresses and custom schema fields, which may be empty for some people. The attribute to use on both sides is Google's `primaryEmail`.